A maintainer tidying the Anthropic Python SDK wants to rename an awkward public function, change a behaviour some users may rely on, and add something the client does automatically. She wonders whether all this calls for a new major release.

The anthropic-sdk-python CLAUDE.md has a rule for each, with the aim of keeping old code working. A rename or removal keeps an alias. A behaviour change users could depend on waits for a deprecation cycle or the next major. New implicit behaviour ships with a way to turn it off.

As for the release number, a major version is rare and is a maintainer's call. A small, technically breaking change doesn't warrant one. Its compatibility impact is described in the pull request instead.